A freelance developer ships a build-status panel for use inside Claude. A client who uses dark mode reports that the panel is a glaring white box. The developer starts writing a second stylesheet with darker hex codes.

The panel is an MCP App, an interactive interface within a Claude conversation, and the host client already supplies color tokens as CSS custom properties. They cover backgrounds, text, and borders, there is also a set of ring tokens such as `color-ring-primary`, and semantic accent colors signal status. All of the tokens automatically adapt to light and dark mode.

```css
.panel {
  background: var(--color-background-primary);
  color: var(--color-text-primary);
}

.build-failed {
  background: var(--color-background-danger);
  color: var(--color-text-danger);
}
```

With these references, `color-text-danger` is `#7F2C28` in light mode and `#EE8884` in dark mode. The developer keeps one set of color rules, with the `success` and `warning` tokens covering the other build states.